Compile error CS9174 appears in code for the Anthropic C# SDK when content blocks are assigned to a `UserMessageParam`'s `Content` with square brackets alone. The brackets do work for `Messages` on `MessageCreateParams`, which makes the slip easy to make. The fix for `Content` is to name the list type, `List<ContentBlockParam>`, which lives with the other message types used for the Claude API and needs `System.Collections.Generic` for `List`.

```csharp
// Fails with CS9174:
// Content = [ new TextBlockParam { Text = "Hello" } ],

// Compiles:
Content = new List<ContentBlockParam>
{
    new TextBlockParam { Text = "Hello" },
},
```